A regulatory affairs specialist reads a line in a protocol discussion saying that the agency favors a certain endpoint, and she cannot tell which document supports it. She refuses to pass along a claim she hasn't seen in the original.

When Claude uses FDA guidance as a reference for a clinical trial protocol, she should ask it to link and quote the guidance it relies on. The link takes her to the original, and the quotation shows which passage to check.

That step verifies the documents Claude found, but it says nothing about ones it overlooked. Claude may miss relevant documents, so she also searches the FDA's guidance herself. The protocol draft is not medical, legal or regulatory advice, and it still goes through clinical, regulatory and legal review.